**Worked Example: Looking Up 2x2 Axes for Three Markets**

Suppose an analyst has to compare competitors in three markets: a group of retail chains, a group of healthcare providers and a group of industrial manufacturers. Each comparison will be a 2x2 matrix, which places companies along two axes and so divides them into four quadrants.

The analyst opens the "Frameworks Reference", the file `references/frameworks.md` in the competitive-analysis skill of the Market Researcher agent plugin, published in Anthropic's GitHub repository anthropics/financial-services. It lists common axis pairs, two apiece, for Technology/SaaS, Consumer/Retail, Financial Services, Healthcare and Industrial. The three markets match three of those five entries.

**Retail chains.** The Consumer/Retail entry offers price point × product range and online × offline presence. For a question about what the chains charge and how much they carry, the analyst takes the first. For a question about sales channels, the second one fits.

**Healthcare providers.** Under Healthcare, the choices are care setting × payer mix and technology enablement × service breadth. The analyst, who wants to show where care is delivered and who pays for it, selects care setting and payer mix, and keeps the other pair for a second chart.

**Manufacturers.** Industrial companies get customization × scale and geographic scope × vertical focus. Because the analyst is contrasting made-to-order producers with large-volume ones, customization against scale is the match.

The repository's README states that its agents draft analyst work product for review by a qualified professional, that they do not make investment recommendations, and that every output is staged for human sign-off.